**Q: My instinct is to phrase clinical-note-extract field descriptions the way a clinician writes, rather than in coding-system terms. Good instinct?**

Yes, it matches the guidance in Anthropic's clinical-note-extract skill from the anthropics/healthcare repository. The skill advises writing `desc`, the one-line description that the extraction worker reads for each variable, in the note's language rather than the schema's. Its comparison is that "Primary diagnosis as the clinician stated it" extracts better than "ICD-10-CM code for primary dx." If a code is still wanted, the field can carry a `terminology` check, which looks the extracted value up against a connector during validation and attaches the code then.